The Benevity connector in Claude opens a database that includes nonprofit organizations worldwide. Its coverage takes in international organizations as well as local ones, and keyword search works for both. A user on a Pro, Max, Ultra, Team, or Enterprise plan can therefore ask Claude about charities nearby or about organizations in other countries.